**Q: `client.organization.rate_limits` doesn't exist in my TypeScript project. Was the org rate limits endpoint left out of that SDK?**

It's there under a different spelling. You typed the Python name, and the TypeScript SDK uses `client.organization.rateLimits`. Each Anthropic SDK exposes the organization-level endpoints of the Rate Limits API (part of the Claude Platform Admin API) in its own naming style:

| Language | Accessor |
|---|---|
| Python | `client.organization.rate_limits` |
| TypeScript | `client.organization.rateLimits` |
| C#, Go | `client.Organization.RateLimits` |
| Java | `client.organization().rateLimits()` |
| PHP | `$client->organization->rateLimits` |
| Rust | `client.organization().rate_limits()` |

Whichever language you use, the client needs Admin API credentials. Keys scoped to one workspace don't work.